The Common Room plugin's contact-research skill closes with two steps. In the first, Claude pulls a short snapshot of the contact's company: open opportunities, expansion or churn signals, whether other contacts there are active, and how this person's engagement compares to theirs. In the second, it picks the 2–3 strongest conversation hooks. Candidates are a recent activity of the contact's own, a visited page that signals evaluation, a job change or company news, the persona from Common Room's Spark research, or the person's role in an active deal.